Marek keeps his company's infrastructure in Terraform and wants the same automation, plus a CI job, to change how much developers may spend through the Claude apps gateway. Neither job has a person signing in.

For machine callers that modify limits, the gateway has `write_keys`, an optional array of `{id, key}` entries in the `admin` block of `gateway.yaml`. A request whose `x-api-key` header matches one of the keys can list, set and delete spend limits.

```yaml
admin:
  write_keys:
    - { id: terraform, key: "${GATEWAY_ADMIN_WRITE_KEY_TF}" }
    - { id: ci,        key: "${GATEWAY_ADMIN_WRITE_KEY_CI}" }
```

Two rules apply when Marek creates the keys. Each key value must be at least 32 characters long, and each `id` must be unique across both `write_keys` and the read-only `read_keys` array. The `${VAR}` form pulls each value from an environment variable at boot, and boot fails if the variable is undefined.